Audience Strategies, which produces the annual "State of Electronic Music" report with the Night Time Industries Association, cut its production schedule after adopting Claude. Anthropic's case study on the company reports two timing results. The overall report creation timeline was compressed from 3 months to 4 weeks, and the writing phase was shortened from 4 weeks to just a few days.